**Q: Should agents compile each file as they translate it? Using the Claude Code Migration Kit.**

By default, no. The kit's rulebook template, `templates/RULEBOOK.md`, says translation drafts do not need to compile, and it instructs agents in bold: "Do not run the compiler." The reason given is that the compiler grades everything later, in Step 4 of the kit's six-step process.

There is one exception. If your target language has a cheap typechecker, such as tsc or go vet, you replace that rule with what the kit calls the "cheap-referee" variant. That variant is described in Step 4 of the kit's README and appears in `examples/run1-toml/RULEBOOK.md` §0.